The month-end-prep skill in Anthropic's Small Business plugin shows an example of the note that names a close packet's sources:

```
Reconciled: Xero (ledger: bills, invoices, and bank transactions), Shopify
(settlements), PayPal, Ramp (cards).
Not available: Stripe — auth expired Jul 24. Stripe activity is not included
in this close.
```

The note has two parts. "Reconciled:" lists the systems used, with roles such as ledger, settlements or cards. "Not available:" names the missing system, gives the reason, and states that its activity is left out of the close.